# Worked Example: One Task App, Two Zoom Chat APIs

The API Selection Guide in the team-chat skill of the partner-built Zoom plugin (anthropics/knowledge-work-plugins repository) uses a task management app to show that Zoom's two chat APIs can work side by side. The Team Chat API sends messages as an authenticated user, and the Chatbot API sends messages as a bot. The guide lists "I can only use one API per app" as a misconception and states that both APIs can be used in the same application.

**Creating a task.** When someone creates a task, the app calls the Team Chat API. The message "User created task #123" appears as coming from that user.

**Reminding about a task.** Reminders go through the Chatbot API. The bot posts "Task #123 is due today [View] [Snooze]", where View and Snooze are buttons.

**Authorizing the user side.** Posting as a user depends on User OAuth with the authorization_code flow, which involves two different URLs. The guide says to keep `https://zoom.us/oauth/authorize` for the user consent step and to use `https://zoom.us/oauth/token` for token exchange. Its sample begins by building the consent URL and then trades the returned code for tokens:

```javascript
// Step 1: Redirect user to OAuth consent page
const authUrl = `https://zoom.us/oauth/authorize?response_type=code&client_id=${CLIENT_ID}&redirect_uri=${REDIRECT_URI}`;

// Step 2: Exchange auth code for access token
const tokens = await exchangeCodeForToken(code);
```

The resulting access token is sent as a bearer token to `https://api.zoom.us/v2/chat/users/me/messages`. The bot's reminders go to a separate endpoint, `https://api.zoom.us/v2/im/chat/messages`, with a token obtained through the client credentials grant. Keeping each token with its own endpoint matters, because the guide attributes most implementation issues to mixing user-type auth with bot-type endpoints, or the opposite.